# A design conversation: adding async tools to a nightly agent

Priya runs a nightly agent on Claude Managed Agents (beta, header `managed-agents-2026-04-01`). She asked her colleague Tom what changes with async tools.

**Priya:** We use a scheduled deployment, a self-hosted sandbox and session webhooks. Do we lose any of them?

**Tom:** All three are supported. So are permission policies, session budgets, subagents and advisors, workflow runs, defined outcomes, MCP servers, web fetch and OpenTelemetry spans. Most come with their own rules. Update the self-hosted worker first, and expect that a call might get no webhook.

**Priya:** We send `user.define_outcome` partway through the job.

**Tom:** Watch the status when you send it. If the session is `running`, the event waits for the turn to end. At `requires_action`, you get a 400. The outcome evaluation itself also holds off until the turn ends, and async tools don't apply to the evaluation's thread.

**Priya:** The agent consults an advisor model too.

**Tom:** Async tools don't apply to the advisor's thread either. Your thread stays `running` during the consultation, and a message you send can wait for the advice.

**Priya:** The slowest step is a nine-hour MCP Task, one of those long calls that the MCP server runs while the agent does other work. We're on Claude Platform on AWS.

**Tom:** There, the session requires reauthentication 6 hours after the last user event. If that comes before the task ends, the session goes idle with an error and the script gets no result. Send a `user.message` before the 6 hours pass, and keep the task on the primary thread, since that message doesn't reauthenticate a subagent's thread.

**Priya:** And if we move to first-party Claude Managed Agents?

**Tom:** It can happen once a session is several days old. Start long tasks in a new session.